**Input limits for the example user search tool**

A search string must run from 2 to 200 characters in the `query` field. The `limit` field takes an integer between 1 and 100 and defaults to 20, while `offset` takes an integer of 0 or more and defaults to 0. Output style is chosen by `response_format`, declared with `z.nativeEnum(ResponseFormat)` and defaulting to markdown. Unknown fields are rejected because the Zod object ends in `.strict()`. These rules make up `UserSearchInputSchema`, used by the fictional Example Service server in Anthropic's mcp-builder Node/TypeScript MCP guide, which covers SDK v1 for projects that already use it.